How much Claude should reason for a given task is now something developers have to decide, and two things are credited with creating that decision: adaptive thinking and effort controls. This claim, including the characterization of the decision as new, comes from the published description of a Code w/ Claude 2026 session. Anthropic lists that session on claude.com under the title "The thinking lever."